**Matching an administrative job to a feature (Anthropic-managed Claude on Google Cloud)**

Capping spend for a whole organization or for one workspace is done with spend limits in the Claude Console when you use Claude Models on Google Cloud (Anthropic managed). Reading rate limits from code calls for the Rate Limits API. Tying activity to your end customers relies on user profiles. For usage and cost reporting there is the beta Usage and Cost Analytics API, while the legacy Usage and Cost API offers only its usage endpoint on this platform. Workspaces can be reached either from the Claude Console or programmatically with the Admin API.